A technical writer drafts long, multi-paragraph instructions for Claude Code in a separate text file, then copies them into the terminal. She also keeps scrolling back to reread Claude's last answer while she writes.

Claude Code can open the prompt, or a custom response, directly in her default text editor. She presses `Ctrl+G`, or `Ctrl+X Ctrl+E`, which is the readline-native binding.

To have the last answer in view, she runs `/config` and turns on **Show last response in external editor**. Claude's previous reply then appears above her prompt as context, commented out with `#`. She has no cleanup to do, since Claude Code strips that comment block when she saves.